With `transcript_page_read_limit_exceeded` in `error.details.error_code`, the Compliance API reports that a page of a session's transcript is too large to read. The status is 400, and the response comes from the local session messages endpoint. Local sessions run on users' machines, while remote sessions run in the cloud. A very large local session can trigger the error although each parameter in the request is valid. Do not send the same request again.